**I've always done OAuth by sending people out to a browser, so I assume a Zoom App has to redirect users out of Zoom whenever they authorize. True?**

That assumption is mistaken. The Zoom Apps SDK offers In-Client OAuth, where `zoomSdk.authorize()` keeps the user in Zoom with no browser redirect. The zoom-apps-sdk skill in the Zoom plugin (anthropics/knowledge-work-plugins) prefers it over web OAuth for user experience and says the web redirect is only needed for the initial install from the Marketplace. It also says to always implement PKCE, the mechanism that uses a `code_verifier` and a `code_challenge`. A worked example, including token exchange and storage, is in the skill's `examples/in-client-oauth.md`.